**Q: I'm new to this. If I just type "Create a coverage initiation report for Tesla" with the initiating-coverage skill, what is supposed to happen first?**

A: You should get a question back before any work begins. For a whole-report request like that, the initiating-coverage skill in anthropics/financial-services tells Claude not to start any task and never to assume which one to begin with. Claude is to list the 5 tasks and ask you to choose. The scripted reply ends this way:

```
1. Company Research - Research business, management, industry
2. Financial Modeling - Build projection model
3. Valuation Analysis - DCF and comparable companies
4. Chart Generation - Create 25-35 charts
5. Report Assembly - Compile final report

Which task would you like to start with?
```